A cache read rate of 0.1x makes each refresh of the 5-minute prompt cache twice as expensive, relative to input price, as the 0.05x of Claude Opus 5.5 and Claude Sonnet 5.5. That higher rate applies to Claude Haiku 5.5, which therefore uses the any-model guidance instead of keep-alive rules: the 5-minute default when turns are seconds apart or gaps over an hour are common, and the 1-hour duration when about 1 gap in 20 or more falls between 5 minutes and an hour and few run longer.